Candle seller Amara asks Claude for iOS for a Home Screen widget showing today's payments. It comes back saying "Can't use Stripe."

Custom Claude widgets, in beta on the Pro, Max, and Ultra plans, can't use these:

- Claude Docs, including documents and sheets (Google Sheets works)
- Claude Data
- Most finance, health, or fitness apps, such as QuickBooks, TurboTax, Credit Karma, Stripe, and Strava
- Some other connectors that the directory lists under finance or health
- Connectors that start Claude Code sessions

A widget that needs one of these apps says so, as hers did. Finance, health, or fitness information can still reach a widget through a connector the user adds, a website, or an email. If Amara gets her sales figures by email, that is a route she can ask Claude to use.